A nonprofit's grant-proposal reviewer scores drafts overnight. Its configuration file, copied unchanged from Claude Sonnet 5 to Claude Sonnet 5.5, keeps the same thoroughness value, yet token usage and the depth of the feedback have both shifted.

That value is `effort` (`output_config.effort` in the Messages API), which controls how many tokens Claude spends. Claude Sonnet 5.5 supports all five levels, `low`, `medium`, `high`, `xhigh` and `max`, but they are calibrated differently. A given level doesn't produce the same amount of thinking as it did on Claude Sonnet 5.

Instead of carrying the old setting over, run a fresh effort sweep: put the same evals (the team's test proposals) through each level and compare the results. Begin at `high`, the Claude API default for Claude Sonnet 5.5, which is the starting point unless a workload is agentic or latency-sensitive. This overnight review is neither.